Appearing in the `api_keys` list of an effective organization settings response does not prove that a Compliance Access Key can call that endpoint. Anthropic's Compliance API keeps certain older keys in the list for audit and cleanup even though their only scope no longer grants access and cannot be chosen for new keys. The endpoint required that scope before June 30, 2026, and `read:compliance_org_data` is the requirement today. The retired scope to look for is `read:compliance_org_settings`.